The two endpoints of the legacy Usage and Cost API for Claude Console organizations do not cover identical ground. `/v1/organizations/cost_report`, the cost endpoint, includes code execution but leaves out Priority Tier costs, because Priority Tier uses a different billing model. `/v1/organizations/usage_report/messages`, the usage endpoint, is the place to track Priority Tier, yet it does not include code execution. An organization that uses both code execution and Priority Tier has to call both endpoints to follow each one.